**Q: I'm new to this. I added my MCP server to Claude by pasting its URL, and I'd like to use file transfers with it. What setting am I missing?**

No setting will turn it on, because adding a server by URL makes it a custom connector, and file transfers aren't available to custom connectors.

They work only with a directory connector, which is an MCP server listed in Anthropic's directory after review. Two further conditions apply even then. The listing has to meet the file transfer requirements, and the feature works only where it is available. For example, Claude doesn't transfer files for a listing that uses a URL pattern, where each customer enters their own server URL.